Row 1 and rule S4 of the Compliance API's daily Security posture check settle two example controls on a first run. For `directory_sync_enabled`, the store holds an `attested` activity with `accepted_risk`, created at `2026-10-20T15:04:00.220114Z`. The endpoint's response gives `failed_check_accepted_risk`, `state` `in_force`, and the same time in `attested_at`, which is decision-table row 1: Match. For `allowed_invite_domains`, nothing is stored, `status` is `descriptive`, and `attestation` is `null`. Set-aside rule S4, which skips `descriptive`, `not_applicable`, and `not_evaluated` entries, removes it from the comparison.